Giving an agent in Claude Managed Agents a data file to work on takes two beta calls in the TypeScript SDK: upload the file, then name it when creating the session. The location for the file has to be absolute, so `/data.csv` qualifies and a relative path does not. That location goes in `mount_path`, inside an entry of the session's `resources` array.

```ts
const uploaded = await client.beta.files.upload({ file })

await client.beta.sessions.create({
  /* ... */
  resources: [
    { type: 'file', file_id: uploaded.id, mount_path: '/data.csv' },
  ],
})
```